**If our team standardizes on "anything version 5 or later", can we assume uniform limits across Claude families?**

Yes, for context and output. All 13 current 5-series Claude models are Active with a 1M-token context window and a 128K max output. They break down as three Fable (5, 5.1, 5.2), three Mythos (5, 5.1, 5.2), three Opus (5, 5.5, 5.6), three Sonnet (5, 5.5, 5.6) and one Haiku, Claude Haiku 5.5 (`claude-haiku-5-5`).

Availability is the part that is not uniform. The three Claude Mythos models are limited to verified organizations, which leaves ten 5-series models for an organization that is not verified.